# Troubleshooting: unexpected token behavior in a C# MCP server

These entries apply to an MCP server built with the MCP C# SDK and ASP.NET Core's JWT bearer authentication (`AddJwtBearer`) on .NET 10. That handler downloads signing keys from the authorization server and uses them to validate signature, issuer, audience, and lifetime.

**Requests fail with `500` and the metadata URL starts with `http://`.**
The handler fetches metadata over HTTPS only, and any other URL makes requests fail this way. If you are developing against a local authorization server on plain HTTP, add this inside `AddJwtBearer`, and use it in development only:

```csharp
options.RequireHttpsMetadata = false;
```

**Clients get `401` although the real problem is that the keys never arrived.**
When the server has not managed to download the signing keys even once, ASP.NET Core answers `401` by default. Add this event so the call throws and the client receives `500`:

```csharp
OnAuthenticationFailed = context => context.Options.ConfigurationManager!
    .GetConfigurationAsync(context.HttpContext.RequestAborted),
```

**Tokens signed with a newly introduced key are refused for minutes.**
Keys are downloaded again every 12 hours, or when a token arrives with a key that the server doesn't know. Until that download finishes, the answer to the unknown key is `401`. The default allows this at most once every five minutes, which is how long a new key can be refused. Shorten the wait:

```csharp
options.RefreshInterval = TimeSpan.FromSeconds(30);
```

**An expired token still works.**
The default tolerance accepts tokens for five minutes after expiry. Reduce it in `TokenValidationParameters`:

```csharp
ClockSkew = TimeSpan.FromSeconds(30),
```